**`error_result()` in the Claude Rust SDK and async tools**

`error_result()` builds a `tool_result` with `is_error` set. That makes it unsuitable for any result that carries `status`, the field async tools use on the Messages API to describe a call's state, because one block can't hold both fields. Start from `call.result("...")` and chain `.status(...)` in its place, as in this running result:

```rust
call.result("...").status(ToolResultBlockParamStatus::Running)
```